No configuration lets a session keep an eleventh dynamic workflow run open on a self-hosted Claude Managed Agents server. Ten open runs per session is where the limit starts and also the highest that it can go, and the server refuses to start a further run once a session reaches its limit. Lower values are allowed, down to one. The key for this is `workflows.max_open_runs`, and its environment variable is `CMA_WORKFLOWS__MAX_OPEN_RUNS`.